**Q: Zoom plugin in Claude Code, `-32001 Access token is required`. Fix?**

Set the token and reload. The MCP error reference in the partner-built Zoom plugin (anthropics/knowledge-work-plugins, `zoom-mcp` skill) explains that `-32001` with the message `Access token is required` means the Authorization header is missing because the plugin's bundled connector has no token. Export the environment variable:

```bash
export ZOOM_MCP_ACCESS_TOKEN="your_zoom_user_oauth_access_token"
```

After setting it, restart Claude Code or re-enable the plugin. Read the message text as well as the number, because `-32001` also appears with a different message, `Invalid access token`, which has its own causes and fix.